The servers' connection string, `database.url` on Kubernetes, can be pointed at the database itself to take self-hosted Claude Managed Agents off PgBouncer transaction mode before the 0.20.0 upgrade. Make the edit in the old release's files and in the new release's files, so that a rollback connects directly too. Then apply it only to the release that's running now. Wait for any restart to finish, and start a session to check that the servers work.